**System prompt instruction for skipping a preamble**

The system prompt, sent in the Messages API `system` field, can replace a prefill whose purpose was to skip Claude's preamble. A prefill is an `assistant` message placed last in `messages`. Without one, ask in the system prompt for a direct answer and end `messages` with a `user` message. The instruction doesn't guarantee the opening, so check the text.

```python
import anthropic

message = anthropic.Anthropic().messages.create(
    model="claude-opus-5-6",
    max_tokens=1024,
    system="Answer directly, with no preamble.",
    messages=[{"role": "user", "content": "Can you describe LLMs to me?"}],
)
```